**`deniedModels` in Claude Code**

`deniedModels` is a managed setting, available in Claude Code v2.1.283 or later, that lists models to block. A listed model is blocked even when the `availableModels` allowlist permits it, and the key also works with no allowlist at all. A release that no entry blocks stays permitted. This example permits Opus and Sonnet models and blocks Opus 5.5 in every spelling, including dated and provider-specific IDs:

```json
{
  "availableModels": ["opus", "sonnet"],
  "deniedModels": ["claude-opus-5-5"]
}
```